A Unity app built on the Zoom Video SDK can run into four kinds of trouble that one short guide addresses: an API described in the native docs is not available, join or session events misbehave, a platform build has permission problems, or rendering and state do not match. That guide is titled "Unity Common Issues". It belongs to the Video SDK skill of the Zoom plugin for Claude, which Anthropic's GitHub repository `anthropics/knowledge-work-plugins` holds in the `partner-built/zoom-plugin` directory, at `skills/video-sdk/unity/troubleshooting/common-issues.md`.